**One feature, two Java SDK releases on 2026-04-09**

On 2026-04-09 Anthropic shipped two consecutive versions of its Java SDK, 2.23.0 and 2.24.0, and each of them named the same API addition. That shared addition was the advisor tool, which entered the Anthropic Java SDK in beta rather than as a generally available feature.